**What do I have to send for desktop automation on Claude Haiku 4.5?**

*First time using a beta feature. People mention a dated header, and I see two of them.*

For Claude Haiku 4.5, send `computer-use-2025-01-24`. A beta header gives a request access to a feature before it joins the standard API, and the computer use tool, which lets Claude take screenshots and control the mouse and keyboard, is in beta on this model.

The header pairs with the `computer_20250124` tool version and must accompany every request. With an SDK, use the beta namespace and pass the header through `betas` (`Betas` in C# and Go, `.addBeta()` in Java, `.add_beta()` in Rust). The other header, `computer-use-2025-11-24`, belongs to the `computer_20251124` tool version.